Two failure notices in a row for the same customer-managed encryption key, or a recovery notice that nothing preceded, are both possible on Claude Platform, because a notice can be missed. Monitoring should therefore rest on three things: alerts on the three `cmek_key` errors from the Messages API (`cmek_key_disabled`, `cmek_key_network_blocked`, `cmek_key_unreachable`), a regular catch-up on missed events, and the organization webhook events (beta) themselves, `external_key.failed` and `external_key.recovered`.